**Could the Security posture page show Passed while the check is actually failing? How would I catch that?**

It may, and the Compliance API's daily comparison of stored attestation activities with the Security posture endpoint's results has a case for it. Look for all of these together:

- The newest stored activity is `attested`, `changed`, or `renewed`, with Completed (`completed`).
- Its `created_at` is later than your first run, meaning the `evaluated_at` of the organization's first 200.
- On the first run that compares the activity, `attestation` is `null`, and `status` is `failed` with a `current_value`.

The verdict is Look into. Most Look into verdicts wait for the next run that reads the organization to show them again, but this one is flagged for review with no wait.